**Q: Procurement only approves Microsoft Foundry for model traffic. Which parts of the Claude for commerce blueprint does that leave us?**

Two of its three runtimes. Claude for commerce is an open-source reference implementation of a shopping agent and a merchant agent, each built on the Messages API, the Claude Agent SDK, and Claude Managed Agents. The Messages API and Agent SDK versions can target Microsoft Foundry. Those same two versions also work with the Claude API, Amazon Bedrock, Claude Models on Google Cloud (Google managed), or a gateway that you operate yourself. The Claude Managed Agents version is the exception, because it runs on the Claude API. With a Foundry-only rule, choose between the Messages API path and the Agent SDK path.